A developer who wants access to a Zoom meeting's audio, video, transcription, screen share and chat, but does not want a bot to join as a visible participant, can build on Real-Time Media Streams, abbreviated RTMS. Instructions for making such a bot resilient appear in an example guide within the partner-built Zoom plugin's rtms skill. The plugin is published in Anthropic's anthropics/knowledge-work-plugins repository on GitHub, and the guide's path inside the plugin is `skills/rtms/examples/rtms-bot.md`.